No pictures appear in the `report.html` for a campsite-map generator, although Claude drew an SVG for every case and the runner listed each one as an attachment. The developer suspects broken paths and considers rewriting them.

The cause is the report builder. The claude-api skill has two: the full viewer (`build-report.mjs`), which is usually absent, and `build-report-lite.mjs`, which is always extracted with the skill. The lite report renders no artifacts at all. It links each trace file, and the user opens the `ref` paths directly.

The paths should stay as they are. Each attachment's `ref` is kept relative to the flow root, `.claude/hillclimb/<flow>/`, whichever builder runs. A value such as `baseline/out/case_3.svg` lets the developer open the map by hand today, and the full viewer can render the same entry when it is present.